We're pinned to an `@anthropic-ai/sdk` release from before 0.136.0. Must we upgrade to get unbuffered tool input on a Zod tool?

No upgrade is required. The setting is `eager_input_streaming`, which makes the Claude API stream a tool's input fragments as they are generated instead of buffering each parameter. From `@anthropic-ai/sdk` 0.136.0 onward, the TypeScript tool runner (beta) helpers `betaZodTool()` and `betaTool()` take it directly as an option. On earlier versions, spread the helper's result into a new object and add the field yourself:

```typescript
const tool = { ...betaZodTool({...}), eager_input_streaming: true }
```

Use it only on streamed requests, since non-streaming ones ignore it. The two helpers differ on safety: `betaZodTool` validates input before calling `run`, while `betaTool()` hands `run` whatever was parsed, so validate there.